**Questions and answers about Claude's usage warnings**

*Which limits can trigger a warning?*
Any of your plan's limits can. Claude plans carry a weekly limit and a five-hour session limit, though verified Ultra accounts have no five-hour session limit. On some plans there is an extra weekly limit just for Fable.

*Why does my warning show a percentage when a colleague's does not?*
The basic texts are "Approaching session limit" and "Approaching weekly limit." Whenever the percentage is available, Claude displays how much you have consumed instead, for example "You've used X% of your weekly limit."

*I have usage credits enabled. What will I see when I pass a limit?*
Usage credits, available on paid plans in Usage settings, move your requests to pay-as-you-go pricing once a plan limit is reached. In place of the limit-reached error, Claude shows "5-hour limit resets [time] - continuing with usage credits" or "Now using credits. Your plan limit resets [day] at [time]".

*The "approaching" warning is still there after I hit the limit. Am I blocked?*
Not if usage credits have taken over. The warning may linger at the moment of the switch, which can look like a cutoff. Your work continues, and the text becomes "Now using credits" after your next request goes through.

*Do credits also help when my Team plan's shared limit runs out?*
Yes. A Team plan can have a shared daily or weekly limit on the whole team's usage. When it is reached, you continue on usage credits if they are turned on. If they are not, you wait for the limit to reset.